Malik's Slack helper for a design agency runs one agent conversation per thread. He wants replies in a thread to continue the same conversation, but he has nothing to identify it by and has started guessing from transcript file names on disk.

In the Claude Agent SDK, the session ID needed for `resume` arrives on the result message that `query()` yields. He captures it while looping over the messages. In TypeScript:

```typescript
if (message.type === "result") {
  sessionId = message.session_id;
}
```

In Python, with `ResultMessage` imported from `claude_agent_sdk`:

```python
if isinstance(message, ResultMessage):
    session_id = message.session_id
```

The field is named `session_id` in both languages. Malik saves it against the thread and later passes it as `resume`, together with the same session store (the backend that holds the mirrored transcript). Connection or process failures yield no result message, so his code must allow for having no ID.